**What a user sees while picking an option in a Claude Code mod**

A terminal pane in a Claude Code mod might show one line reading "Format" with "Markdown" beside it. When that control is open, every option appears under the label with one of them marked in inverse video. Choosing HTML collapses the list, and the line then displays HTML as the current choice. The control that behaves this way is the `Select` element, which displays its label and current option when closed and its full option list when open.